**Q: Reviewing a Java pull request. The author loops over Claude's tool runner only to save the last message. Should I ask for a one-line call instead?**

Approve the loop, because that is the way to do it in Java. The Java SDK's tool runner (beta), which executes the tools Claude calls and returns their results, has no `until_done()` shortcut like the Python SDK's. Getting the final message means iterating the `BetaToolRunner` to exhaustion and keeping the last one:

```java
BetaMessage finalMessage = null;
for (BetaMessage message : runner) {
    finalMessage = message;
}
for (BetaContentBlock block : finalMessage.content()) {
    block.text().ifPresent(textBlock -> IO.println(textBlock.text()));
}
```

Here `runner` comes from `client.beta().messages().toolRunner(...)`. Iteration ends when Claude returns a message without a tool use, or at `.maxIterations()` if it was set.